The code execution tool of the Anthropic API produces responses made of multiple block types when Claude uses it. Text blocks contain Claude's analysis and explanations. Server tool use blocks contain the actual code that Claude decided to run. Code execution tool result blocks contain the output from running that code.